A junior identity engineer named Tobias has a ticket that says only "set up our own app so the Claude email add-in can reach mailboxes." He has the Microsoft Entra admin center open and does not know which account type or redirect address to enter.

Claude for Outlook can use a single-tenant Entra application in place of Anthropic's multi-tenant one, for organizations whose policy does not permit consenting to a third-party multi-tenant application. Tobias goes to App registrations, creates a new registration, and chooses "Accounts in this organizational directory only". Under Authentication, he adds a Single-page application platform with this redirect URI:

```
brk-multihub://pivot.claude.ai
```

In Advanced settings, he sets "Allow public client flows" to Yes. Two steps remain after that: adding the Microsoft Graph delegated permissions with admin consent, and putting the application's client ID into the add-in's manifest as `graph_client_id`.